A flaky office network at a documentary film studio interrupts the job that pulls security sign-off records a few times a week. The developer started a queue that remembers each failed page so it can be replayed later.

That queue is unnecessary when reading Security posture activities from the Claude Platform Compliance API Activity Feed on the recommended schedule. If a request is still failing after the retries that Compliance API error handling calls for, the job ends the run. Every run reads a full look-back window of 4 hours and skips any `id` already stored, so the next run covers the same ground.

A longer outage is handled differently. If runs fail or stop for more than 4 hours, some activities fall outside the short window. The daily re-read, which is the same loop with a 15-day window, reads those missed activities the next time it runs.